A clean filesystem for each session, resource limits, and network controls set per session are the reasons to move past in-process execution with self-hosted workers for Claude Managed Agents (beta). The pattern that provides this stronger isolation has a poller claim sessions and start a new sandbox for each. It is called sandbox per session, and Kubernetes users have a Helm chart for it.